Three colleagues at a veterinary clinic want to learn about AI together but doubt that one course can suit them all. The receptionist has never tried it and only got curious after a friend showed her something they had made. The practice manager has just started and wants help with her work. One of the vets has used Claude, Anthropic's AI assistant, for a while and suspects he is only scratching the surface.

Claude 101, a course on Claude Academy, is meant for all three of these starting points: people who have never tried AI, people just getting started, and experienced users who want more from Claude. None of them needs to look for a separate beginner or advanced option before starting. All three can enroll their attention in the same course and begin with its Orientation lesson.